Amara handles networking for a publishing house. Editors report that when they use Auto mode, a task prints `API Error: Connection lost mid-response` before any complaint about a safety check, and a developer sees `Connection problem` cards in Code. The company runs Claude Desktop on third-party (3P) through an LLM gateway.

These symptoms mean that responses end before the verdicts of the provider's Auto mode review arrive. Amara should therefore check her route against the gateway's streaming and timeouts requirements. This differs from the case where actions show as `Blocked` and are followed simply by `Auto mode’s safety check was unavailable` or `Auto mode is unavailable`. There, the session can't read the verdicts, and the `server_unrecognized_result` row under the Auto mode check results in the diagnostic report is the one to follow.